**Q: My build script spawns plenty of child processes. Am I right that Anthropic Sandbox Runtime covers those too on macOS and Linux, and what is it built on?**

You are right. Anthropic Sandbox Runtime (`srt`) uses OS-level primitives to enforce restrictions that apply to the entire process tree, so the rules extend past the first command to the processes it starts. The mechanism depends on the platform. On macOS, the tool uses `sandbox-exec` with Seatbelt profiles that it generates dynamically. Linux is handled with bubblewrap, which provides containerization with network namespace isolation.